A DSMB/SMC (data and safety monitoring board or safety monitoring committee) is listed as required in six situations by the Section 10.6 guidance of Anthropic's clinical-trial-protocol skill: high-risk studies with mortality or morbidity endpoints, serious toxicities, vulnerable populations, blinded trials with interim analyses, large multi-site trials, and NIH-funded studies on a risk-based footing. It is not required for low-risk, short-duration or small studies with internal monitoring. Without one, oversight consists of internal monitoring by the medical monitor or sponsor, periodic safety review, and institutional review board (IRB) continuing review.